**Q: I pinned both default model variables on our Claude Code self-hosted runner, so every session is safe from the new models we can't reach yet. True?**

Not every session. Pinning is the right first step: Claude Code 2.1.354 changed the self-hosted runner's default Opus and Sonnet, and without access or quota, sessions can fail, hang or switch model. Set both `ANTHROPIC_DEFAULT_OPUS_MODEL` and `ANTHROPIC_DEFAULT_SONNET_MODEL`.

Those two variables don't cover a session that is sent `claude-opus-5-6` (Claude Opus 5.6) by name. If your gateway lacks that model, either add it, or put a fallback in the runner's settings:

```json
"fallbackModel": ["claude-opus-5-5"]
```